Sending `"headers": null` is not allowed when changing a Claude API telemetry destination (an OTLP/HTTP endpoint that receives OpenTelemetry spans), although a single entry inside that map may be `null`. The same ban covers `state` and `workspaces`. Besides individual header values, the fields that may be `null` are `display_name`, `traces`, `traces.endpoint_url`, `traces.content_mode` and `traces.max_content_bytes`. That is the full list for the beta endpoint `POST /v1/organizations/telemetry_destinations/{destination_id}`.